**Rotate a secret after deleting it from managed settings**

Suppose an Owner takes a credential out of the organization's centrally delivered Claude Code policy. Deleting it is only half of the cleanup, and the credential must also be rotated. The reason is that prior versions of the configuration still hold the value after it disappears from the current one. This warning applies to server-managed settings on Teams and Enterprise plans.